**Where do the secrets go for self-hosted Claude Managed Agents under Docker Compose? Should I regenerate them on every run?**

Compose reads them from a `.env` file that sits beside `docker-compose.yml`, in the release archive's `compose` directory. Don't regenerate it: if an earlier run left you a `.env`, keep that file and skip the creation step. For a first run, create it like this:

```bash
(umask 077; set -C; cat > .env) <<EOF
CMA_PG_USER=cma_server
CMA_PG_PASSWORD=$(openssl rand -hex 32)
ANTHROPIC_API_KEY=sk-ant-...
CMA_SERVER__API_KEY=$(openssl rand -hex 32)
CMA_STORE__CREDENTIALS_ENCRYPTION_KEY=$(openssl rand -base64 32)
EOF
```

The three `openssl` calls fill in generated values. One edit remains: open `.env` in an editor and swap the `sk-ant-...` placeholder for your Claude API key.